At a furniture retailer, the network team runs a proxy that decrypts every outbound connection and grants no exceptions. A developer exposing the inventory system to Claude needs a list of the containers to rebuild.

An MCP tunnel in Claude Enterprise supports this as the choice to inspect all connections. It is appropriate only when the team trusts the forward proxy with both the setup token and the connect token.

The list depends on how certificates are handled. When the install uses a setup token, the developer adds the forward proxy's certificate authority (CA) certificate to both `tunnel-gateway` and `tunnel-client`. When the retailer brings its own certificates and has no setup token, only `tunnel-client` gets the CA. Once `tunnel-client` trusts that CA, the forward proxy can send its own requests to the MCP servers, so each server should require OAuth.